**Decision guide: choosing Zoom RTMS audio, screen share and transcript settings**

A client that speaks Zoom RTMS without the SDK picks its formats in the handshake on the media WebSocket, the data connection. The options below come from the manual WebSocket example in the partner-built Zoom plugin's RTMS skill (anthropics/knowledge-work-plugins).

**Audio**
- *Packaging:* set `content_type` to 1 for RTP or 2 for RAW_AUDIO.
- *Mono or stereo:* `channel` 1 is mono and 2 is stereo, but stereo works with OPUS only. Choosing stereo therefore means `codec` 4. The other codecs are 1 (L16), 2 (G.711) and 3 (G.722).
- *Sample rate:* `sample_rate` is an index, where 0 is 8kHz, 1 is 16kHz, 2 is 32kHz and 3 is 48kHz.
- *One stream or several:* `data_opt` 1 gives mixed audio and 2 gives multi-streams.
- *Chunk length:* `send_rate` is in milliseconds and must be a multiple of 20.

**Screen share**
- `content_type` is 3, RAW_VIDEO, and `resolution` runs 1=SD, 2=HD, 3=FHD, 4=QHD.
- If one frame per second is enough, JPG (`codec` 5) or PNG (6) fits, because 1 fps is their maximum here.
- Anything faster, within the overall 1 to 30 range, leaves H.264 (`codec` 7).

**Transcript**
- Use `content_type` 5 (TEXT) and a `src_language`, where 9 is English.
- To keep one language with no auto-switching, set `enable_lid: false`.

**Reading a rejection.** Status 43, STATUS_INVALID_MEDIA_TRANSCRIPT_SROUCE_LANGUAGE, means the transcript source language is invalid. The example's partial list also has 3 (STATUS_INVALID_SIGNATURE), 8 (STATUS_DUPLICATE_SIGNAL_REQUEST), 16 (STATUS_DUPLICATE_MEDIA_DATA_CONNECTION) and 40 (STATUS_INVALID_RTMS_SESSION_ID). Success is 0, STATUS_OK.